**Memory versions after they are written**

A memory version in the Claude API's beta memory stores is the record of one change to a memory and of who made it. After the version has been written, redaction is the only thing that can alter it. Later changes to the memory leave existing versions as they are; each change adds a new version to the memory's history instead.